**Handover note: inheriting our Claude Managed Agents project**

You now own the research agent, its environment and a long list of finished sessions. Here is what to know before changing any of them.

*The old sessions are there on purpose.* A Managed Agents session that has completed its run stays useful as the debugging record in the Console session viewer, so we leave each one where it is. Remove or freeze a session only when its user explicitly asks. The SDK offers two calls for that, and both are one-way:

- `client.beta.sessions.archive(sessionId)` turns the session read-only, and no unarchive exists.
- `client.beta.sessions.delete(sessionId)` removes it permanently.

*Archive is not a hide button.* The same permanence applies to agents and environments. After either one is archived, new sessions cannot reference it and the step cannot be undone. Before archiving the research agent or its environment, confirm that nothing still creates sessions with it.

*What we use the history for.* Our efficiency review reads the `span.model_request_end` events of past sessions. Each one has a `model_usage` object made for cost tracking and efficiency analysis, with four counts:

```json
{
  "cache_creation_input_tokens": 0,
  "cache_read_input_tokens": 6656,
  "input_tokens": 3571,
  "output_tokens": 727
}
```

In this sample request, tokens read from the cache outnumber ordinary input tokens and nothing was written to the cache.

The review also looks for `agent.thread_context_compacted`. That event marks the points in a long run where the conversation history was summarized to fit context, and its `pre_compaction_tokens` value indicates the size of each squeeze.